**Decision guide: should a team use the Bitly plugin for Claude?**

Three questions help a team assess the Bitly plugin listed in the Claude marketplace, which exposes Bitly functions to Claude as named tools.

**1. Does the stated scope fit the work?**
The marketplace listing describes 27 tools covering link creation, analytics, organizational management and more. It also claims that this makes the plugin the most complete link management solution available in any AI assistant. A team should read that superlative as the listing's own claim and compare the named tools with its actual tasks.

**2. Does the team work across organizations and groups?**
Six named tools address users, organizations and groups. One refers to a user (`get_user`) and one to organizations (`get_organizations`). Two refer to groups themselves (`get_groups` and `get_group_details`). The last two connect groups with short links (`get_group_short_links` and `get_group_short_links_sorted`). A team whose questions concern a group's links would look at those two first.

**3. Does the team trust the developer?**
The Bitly listing tells users to rely only on plugins from developers they trust. It explains the warning this way: "Anthropic does not control which tools developers make available and cannot verify that they will work as intended or that they won’t change." Appearing in the Claude marketplace is therefore not a verification by Anthropic that the tools work as intended or will stay the same. If the team does not trust the developer, the warning advises against using the plugin.